**What trace settings can I read from a telemetry destination in the Anthropic Terraform provider?**

They sit under the `traces` attribute of the `anthropic_telemetry_destination` data source. A telemetry destination is an OTLP/HTTP endpoint that receives OpenTelemetry spans from an organization's workspaces, and `traces` holds its settings for the traces it receives. The attribute is read-only, and so are its four fields:

- `content_mode` (String): what the exported spans contain.
- `enabled` (Boolean): whether the destination receives traces.
- `endpoint_url` (String): the full URL that traces are posted to, or `null` if the destination has none.
- `max_content_bytes` (Number): the most bytes of content that one exported span can contain, or `null` if only the API's maximum applies.

The provider is in public beta, so breaking changes may require updates to your configuration.